# Questions administrators ask about the Code tab in Claude Desktop

**Can we make everyone sign in through our identity provider?**

On the Team and Enterprise plans, an organization can require single sign-on (SSO) for all users. Both common protocols have setup guidance: "Setting up SSO" in the Help Center handles SAML, and the Claude Enterprise Administrator Guide handles OIDC.

**Where does Claude Code process our code?**

That depends on the session's environment. In a local session, the code is processed on the user's machine. In a cloud session, it is processed on infrastructure that Anthropic manages, unless your organization routes cloud sessions to a self-hosted environment.

**Does a self-hosted environment stop data from going to Anthropic's API?**

No. Every cloud session, including one in a self-hosted environment, sends conversations and code context to Anthropic's API for processing.

**Which port does the app use?**

Plan for HTTPS on port 443. That describes all Claude Desktop traffic other than voice call audio, as long as no custom ports are configured.

**When would a port other than 443 appear?**

It appears when you configure a custom port for one of three things: OTLP, an LLM gateway, or an MCP server. Voice call audio also falls outside the HTTPS-on-443 rule.